**Q: Which numbers is Claude forbidden to make up in a proposal, and why those?**

A: The proposal-builder skill in Anthropic's small-business plugin lists six things never to invent, each with a reason.

- A labor rate, because it is the owner's core economics.
- A material cost, because it moves constantly and varies by supplier.
- A lead time, because it is a promise to the customer.
- A quantity from a photo, because estimated square footage is the classic way a job goes underwater.
- A subcontractor's price, because it is not the owner's number to give.
- A discount, because discounting is always the owner's call.